Newly hired at a nonprofit, a systems administrator sees a role's permission on a whole connector with the action `managed` and wonders whether it is a mistake, since the other rows she has read said `use`. It is a valid value. In the Anthropic Terraform provider's `anthropic_rbac_role_permissions` data source (public beta), grants of the `connector` and `all_connectors` kinds can carry three sorts of `action`.

They may hold a tool-access action, which is `use` or `always_allow`. They may hold the scope action, `grant`. They may also hold an authentication-method action, which is `interactive` or `managed`. Her row is therefore an authentication-method action. The narrower kinds have shorter vocabularies: a `connector_tool` grant carries a tool-access action, and a `connector_scope` grant carries `grant`.